A QA tester at a subscription meal company notices that an agent's draft summary vanishes whenever a customer is put on hold. The developer explains that the cleanup routine runs on any status change, and asks when it should run instead.

The partner-built Zoom plugin for Claude, in Anthropic's knowledge-work-plugins repository, answers this in its context-switching contract for Zoom Contact Center: "Clear or archive engagement state only when end-state logic is complete."

Engagement state in this architecture means the current `engagementId`, the status (`start`, `hold`, `resume`, `end`), and engagement-scoped draft data. A `hold` is not the end state, so it gives no grounds for clearing. The same contract expects state to be restored on each engagement context change, so a switch is no reason to wipe it either. The developer moves cleanup so that it follows the completion of the end-state logic.